**Organization settings > Roles: adding a grant to a custom role**

Organization settings > Roles, on claude.ai or in the Claude Desktop app, is where an Owner or Primary Owner of a Claude Enterprise organization assigns an Anthropic-issued grant to a custom role.

1. Select "Add role," or open the three-dot menu at the end of an existing role's row and select "Edit role."
2. On the Details tab, enter a Role name, and under Groups choose the groups whose members should get access.
3. On the Models tab, scroll to the Grants section.
4. Check the box for each grant the role should have, then select "Save."